**Prosper Global's Sudan market analysis: how much faster with Claude?**

It went from about a week to a day and a half, according to Claude's customer story on Prosper Global, a global humanitarian organization. The task was a market dataset analysis for Prosper Global's Sudan research, and it is listed among the results on the monitoring, evaluation, and learning (MEL) side of the organization. The story also reports that the processing script for that analysis is now in production. This figure is separate from the story's headline result of a week to about an hour, which concerns community feedback analysis in pilot testing of the Community Accountability Reporting Mechanism (CARM).